**Saving the text parts of a runner's final message**

To store what Claude said at the end of a tool run in Go, a program walks the final message's content blocks and keeps the text ones. The Anthropic Go SDK's tool runner is a beta feature, so the switch must match the Beta-namespace type `anthropic.BetaTextBlock` rather than `TextBlock`:

```go
var parts []string
for _, block := range message.Content {
    switch block := block.AsAny().(type) {
    case anthropic.BetaTextBlock:
        parts = append(parts, block.Text)
    }
}
```

`message` is the `*BetaMessage` from `RunToCompletion`, and `AsAny()` is needed because its `Content` is a `[]BetaContentBlockUnion`.